# Claude Opus and Claude Fable 5 in Nate Schmidt's moon-landing test

Nate Schmidt works on evals and model behavior at Cursor, where he evaluates frontier models on long-running, real-world engineering problems. Anthropic profiled him in "Working at the frontier: How Cursor knew Claude Fable 5 was ready for the hardest 1% of problems," published July 17, 2026. One of his personal tests connects a model to a programmable space-flight simulator with a one-line prompt: build a rocket and land it on the moon. He ran it on Claude Opus (the story gives no version number) and, a few weeks later, on Claude Fable 5.

**Claude Opus.** The run lasted twelve to sixteen hours on a second monitor. The model would launch, run out of fuel in orbit and add a lot more fuel, after which the rocket was too heavy to clear the atmosphere. It produced no result.

**Claude Fable 5.** A few minutes in, the rocket reached low orbit and came back down, which looked like the same failure. The transcript showed that this was deliberate: the model had chosen to fly an initial orbital mission to collect telemetry and use it to inform the next trip. A few attempts later a lander was on the moon, and the whole run took a couple of hours.

**Schmidt's reading of the difference.** "With Opus, it was doing local reasoning—thinking about what just happened and what's immediately about to happen," he says. "With Fable it's global reasoning. It's thinking about the entire mission."